Legacy Zero Data Retention (ZDR) calls for a new organization for Enterprise Frontier Safeguards (EFS, beta on Claude Platform) even when the company's Business Associate Agreement (BAA) coverage doesn't rely on it. The company speaks to its Anthropic account team about that organization ahead of accepting the terms. Workloads with protected health information (PHI) run in a separate organization that has HIPAA readiness turned on. To confirm what the BAA covers, the company checks the HIPAA Implementation Guide at https://trust.anthropic.com/resources.